Two approvals landed on a general counsel's desk the same week: a new officer appointment and a change of registered agent. He wants the directors to sign one document covering both.

The consent template in the `/written-consent` skill, from the corporate-legal plugin in Anthropic's claude-for-legal repository, handles this as a multi-resolution consent. Each action moves through three parts. "WHEREAS" recitals give background in one or two sentences, stating the relevant facts and why the board is being asked to act. A "NOW, THEREFORE, BE IT RESOLVED" clause states the specific action in precise language, with names, amounts and the specific agreement or instrument where applicable. "RESOLVED FURTHER" clauses then add related or implementing resolutions, such as which officers may sign documents. The WHEREAS/RESOLVED block repeats for each additional action, so his document would carry one block for the appointment and another for the agent change.